**Q: I'm about to edit the plugin-structure skill in plugin-dev. Any rules for updating it?**

Its README in anthropics/claude-plugins-official gives five maintenance steps for updating this Claude Code plugin development skill:

1. Keep SKILL.md, the skill's core file, lean and focused on core concepts.
2. Move detailed information to `references/`.
3. Add new `examples/` for common patterns.
4. Update the version in the SKILL.md frontmatter.
5. Ensure that all documentation uses imperative/infinitive form.

Under these steps, a long field-by-field explanation belongs in `references/` instead of SKILL.md, and a common pattern gets a new entry in `examples/`.